Permission for Claude to attempt a CAPTCHA lasts three minutes at most and applies to a single human check on a single site. A user grants it in Claude Desktop, while Claude is working in the built-in browser, by selecting **Let Claude try**. The button may be missing because some sites and some tasks don't offer it, or because the owner of a Team or Enterprise organization hasn't yet allowed it.